Sometimes a CLAUDE.md needs to name a path like `@README.md` without pulling that file into Claude Code's context. Surrounding the path with backticks does this, and so does placing it in a fenced code block. Written bare, with no backticks, the same text would import the README. The difference comes from the CLAUDE.md import parser, which ignores Markdown code spans and fenced code blocks when it looks for `@path` references.